Whether AI Companion has been turned on or off in a Zoom meeting reaches a Windows Meeting SDK app as a boolean, in the C++ template from the partner-built Zoom plugin in Anthropic's knowledge-work-plugins repository. The handler for it is `onAICompanionActiveChangeNotice(bool isActive)`. Statistics warnings go to `onMeetingStatisticsWarningNotification(StatisticsWarningType type)`, meeting parameters go to the null-checked `onMeetingParameterNotification(const MeetingParameter* param)`, and suspended participant activities go to `onSuspendParticipantsActivities()`. Together with `onMeetingStatusChanged`, these make up the `MeetingServiceEventListener` handlers.

```cpp
void MeetingServiceEventListener::onAICompanionActiveChangeNotice(bool isActive) {
    std::cout << "AI Companion " << (isActive ? "activated" : "deactivated") << std::endl;
}
```